**Our app calls Claude through Amazon Bedrock. I figured Anthropic's usage reports would include that traffic, since it's all Claude. Right?**

Don't assume so. Anthropic's Usage and Cost Analytics page does not list traffic from Amazon Bedrock, Vertex AI or Microsoft Foundry, so the reports may not cover your app. First find out whether that traffic appears in an organization whose usage reports you hold a credential for. If it does, you can measure from those reports. Otherwise, build the token profile from the `usage` objects your application logs, or from the cloud platform's own billing view. The same approach applies to code that targets Vertex AI or Microsoft Foundry.